**What is `rbac_group_order_version` for in the Claude Code managed settings configuration? Can I parse it to work out how many times the order changed?**

Don't parse it. `rbac_group_order_version` is an opaque string, meaning its contents aren't meant to be interpreted. It identifies the current version of `rbac_group_order`, the precedence list of RBAC Groups with settings, and it changes every time that order changes. Its job comes when you submit a new RBAC Group order: you send the version back along with it. Read it from `GET /v1/organizations/claude_code/managed_settings/configuration` and keep it as-is. The Claude Code Managed Settings API is in beta and restricted to Claude Enterprise organizations.